**Accented domain name refused in `allowed_domains`**

*One site my agent needs has an umlaut in its name. Claude Managed Agents won't take it. Also, do capitals matter?*

Domain lists for the `web_search` and `web_fetch` tools accept ASCII only, so convert the name to its Punycode form, the ASCII encoding that begins with `xn--`, and list that. Capitals don't matter, because hostnames are compared case-insensitively. A single trailing `/` is ignored too.

Otherwise an entry should be a plain hostname. These variations show the boundary:

- `example.com`, `Example.com` and `example.com/` are valid and equivalent.
- `https://example.com` is invalid because of the scheme.
- `example.com:443` is invalid because of the port.
- `*.example.com` is invalid because of the wildcard.

The same format applies to `blocked_domains`, and a violation returns a 400 `invalid_request_error`.